Activities, also called events, are the records that the Compliance API Activity Feed keeps for claude.ai Security posture. They answer three questions: what changed, when, and who changed it. The feed records one when someone attests to a control, meaning they record a statement of how the organization stands on it, and also when someone changes or clears that attestation. An attestation that ends automatically is the exception, because the feed records an activity for it only sometimes.